**Why shared files go missing from an Artifact version ZIP**

The app that displays every Slides deck is an example of files held by an Artifact type, an Artifact whose files are shared by everything made from it. A Claude Compliance API ZIP of a version can skip such files if the type belongs to a different organization than the Artifact (Anthropic owns its built-in types) or has access rules the API does not recognize. Any other file that the version references in another Artifact may also be skipped. The index `files.json` records each one's `original_path`, `sha256`, `size_bytes` and `mime_type` under `omitted_files`.